# How SSH configuration affects Claude Desktop connections on Windows

Claude Desktop connects to the host of an SSH remote session with its built-in SSH client or with an OpenSSH client. The content and location of a user's SSH files influence both which client connects and how it signs in.

**Jump hosts and the built-in client.** A jump host is an intermediate server on the way to the session's host. When a host that stayed on the built-in client is given one, it switches to the OpenSSH client the first time it connects after Claude Desktop has been quit and reopened. In the meantime, the built-in client goes to the host without using the jump host.

**Direct connections and prompts.** With an OpenSSH client that isn't Microsoft's, such as that of Git for Windows, a jump host has another effect: the connection is no longer direct. The same holds if the configuration gives the host a `ProxyCommand`, `KnownHostsCommand`, `PKCS11Provider`, or `SecurityKeyProvider`, or contains a `Match exec` line. Claude Desktop asks for a password, one-time code, or key passphrase only on direct connections, and only if the `ssh-keygen.exe` beside the client works. Where it can't ask, an SSH key that needs nothing typed is the sole way in. Any sign-in that needs input ends with the card "Ask your IT team about your organization's SSH program", and `ssh.log` states why.

**Which files count.** A non-Microsoft client, installed under Program Files or per user, takes its files from the `.ssh` folder of the user's Windows profile. Git Bash may use a different folder, so a key or `known_hosts` entry that works there can be absent for Claude Desktop. System-wide settings come from `etc\ssh` under Git's folder and not from `%ProgramData%\ssh`.